**`--mocks` and `--allow-real-servers` in `claude plugin eval`**

`--mocks <mode>` decides how a plugin's MCP (Model Context Protocol) tool calls are answered during `claude plugin eval` in Claude Code v2.1.269 or later. The default, `record`, answers them from mocks and saves agent-mock answers for replay. `off` ignores mocks and starts the plugin's real MCP servers. `--allow-real-servers`, off by default, works with `--mocks record` and also starts real servers for those that have no mock. For Claude to call a real server, grant its tools by name too, such as `--allow-tools "mcp__plugin_my-plugin_github__*"`.